**Q: Windows admin here. Suppose our Claude Code policy in HKLM gets mangled. Do users' own HKCU settings quietly take over?**

They do not, as of Claude Code 2.1.282 (September 24, 2026). That release changed managed settings on Windows and WSL (Windows Subsystem for Linux). The admin policy lives in HKLM, the machine-wide registry area, or in `managed-settings.json`. When that policy is present but invalid or unreadable, it keeps two user-writable sources from applying: HKCU, the current user's registry area, and `/etc/claude-code` in WSL. The condition is that the admin policy exists; the change covered a policy that is present but broken, so a damaged policy does not hand control to user-writable settings.